**Q: Where is `reference_id` in a Claude API user profile? I can't find it at the top level, and I'm also unsure what `programs` contains.**

It's nested. In the example response of the beta List User Profiles endpoint, `GET /v1/user_profiles`, `reference_id` sits inside the profile's `external_user_details` object, alongside `account_status`, `country`, `email_hash`, `entity_type`, `name_hash` and `onboarded_at`. The `programs` object holds `cyber`, which has `requirements`, `status` and `tiers`, and it also holds `efs`.

```json
{
  "external_user_details": {
    "account_status": "active",
    "country": "US",
    "email_hash": null,
    "entity_type": "business",
    "name_hash": null,
    "onboarded_at": "2024-11-02T08:15:00Z",
    "reference_id": "user_12345"
  },
  "programs": {
    "cyber": {
      "requirements": null,
      "status": "active",
      "tiers": {}
    },
    "efs": null
  }
}
```

Several example values are `null`, so allow for that when parsing.